Amara's team at a freight company runs an application on an aging release of its framework. They want to move to a newer release of that same framework, with no rewrite in another language, and they are wary of changing everything at once.

The code-modernization plugin for Claude Code handles this same-stack version move with its `modernize-uplift` command, listed in the changelog for version 1.0.0. The command works in four stages. First it catalogs what changes between the two versions of the same technology. Next it records a measured baseline. It then migrates one pilot unit, and after that it migrates the rest by playbook. For Amara, that order means a single unit is moved before the rest of the application is.